A team running Claude Managed Agents on Amazon Bedrock cannot give a session an advisor model, meaning a model that the agent consults mid-turn while doing the work itself. That team also cannot select `multiagent_20261001`, the type under which subagents, dynamic workflows, and an advisor can be used together. Multiagent orchestration is offered in beta on Amazon Bedrock, but the single value that the agent's `multiagent` block takes for its `type` on that platform is `coordinator`.